**Need expected values for a unit test on tool names. What does the Java SDK generate from class names?**

When you register a class with `addTool()` on the beta `MessageCreateParams` builder, the Anthropic Java SDK builds the Claude tool name from the class's simple name. Every letter ends up lowercase, and the characters around each uppercase letter determine whether an underscore goes in front of it. These four pairs make good fixtures:

| Class | Tool name |
|---|---|
| `GetWeather` | `get_weather` |
| `ParseJSON` | `parse_json` |
| `MyJSONParser` | `my_json_parser` |
| `S3Upload` | `s3upload` |

The last row is the easy one to get wrong, because an uppercase letter after a digit gets no underscore. These are also the strings that `toolUseBlock.name()` returns on Claude's tool calls, unless the class sets another name with `@JsonTypeName`.